**The `/autocompact` command**

`/autocompact` in Claude Code saves an auto-compact window, the context size at which the conversation compacts automatically, for the current model. The value goes under `modelSettings`, and for that model it takes precedence over `autoCompactWindow` in the same file. In a terminal session there is a second route: run `/config` and pick a size in the **Auto-compact window** row, which also stores the choice for the current model under `modelSettings`. That row requires Claude Code v2.1.334 or later.